Mei is a product manager planning an "Add this tool" button for a chat app. One click would set up a local server that speaks the Model Context Protocol (MCP). Her draft runs the setup quietly in the background and shows a success message afterward.

SEP-1024, the MCP proposal created on 2025-07-22, rules out that design. It establishes a best practice for MCP clients with two parts. The first is explicit user consent, obtained before any local server installation command runs. The second is complete command transparency, meaning the user sees in full what is about to be executed. Mei should reorder her flow so that the app first reveals the whole command, then waits for the user to agree, and only then executes it. SEP-1024 is Final and historical, so the current MCP specification governs the requirements.